Suppose a person in a Claude Enterprise organization is in one group that hides a plugin with "Not available" and another that pre-installs it with "Installed by default." That person receives the plugin pre-installed. Conflicts between group-level plugin settings are settled in favor of the most permissive one: Required ranks highest, followed by Installed by default, then Available to install, with Not available ranking lowest.